**Scopes for mailbox history, mailbox profile and attachments in Zoom Mail?**

All three are read scopes with the `email:` prefix. According to the granular OAuth scopes reference in the Zoom plugin from Anthropic's knowledge-work-plugins repository, listing the history of events for a mailbox uses `email:read:history`, getting the mailbox profile uses `email:read:profile`, and getting a specified attachment for an email uses `email:read:attachment`. The reference files them under the Zoom Mail groups History, Mailbox and Messages.Attachments respectively. Each scope is also listed with an `:admin` variant:

```
email:read:history:admin
email:read:profile:admin
email:read:attachment:admin
```